**Q: I send raw bytes with `client.post(..., body=b"...")` in the Anthropic Python SDK. It only gave a deprecation warning before, so it's still fine on v1, right?**

No. The `0.x` releases accepted `bytes` for `body=` with that warning, but in version 1 the low-level request methods (`client.get`, `post`, `put`, `patch` and `delete`) always JSON-serialise `body=`. Raw payloads go through `content=` instead:

```python
# 0.x
client.post("/v1/example", body=b"raw payload", cast_to=httpx.Response)

# v1
client.post("/v1/example", content=b"raw payload", cast_to=httpx2.Response)
```

The `cast_to` type changes as well, because v1 is built on `httpx2`, an API-compatible fork of `httpx`. Besides bytes, `content=` accepts iterators, which is how you do a streaming upload.